**Q: Our GitHub Enterprise server isn't in `allowedEgressHosts`, yet someone added a plugin marketplace from a private repo on it. I thought the allowlist prevented that.**

It has an exception in Claude Desktop on third-party (3P) 20.24353.0 or later. If you set up the local GitHub connector for github.com or for your GitHub Enterprise server, a user can add a marketplace from a private repository on that server with **Connect GitHub**, even when `allowedEgressHosts` leaves the server out. To keep users from doing so, set `userPluginMarketplacesEnabled` to `false`.

The exception is narrow. A public repository on github.com still needs the `allowedEgressHosts` entry, and so does a repository that the user opens with an access token.